**Does Claude vision read image metadata?**

Image metadata is not an input to Claude vision. No Claude model, Claude Opus 5.6 included, parses or receives metadata from the images passed to it. A prompt that asks about such fields is asking for something the model was never given. An application that needs those details considered can extract them itself and state them in a text content block next to the image.